**Carrefour (Claude plugin)**

Carrefour is a plugin listed in the Claude marketplace, at claude.com/marketplace/plugins/carrefour. It is meant for grocery shopping done through a conversation with Claude. The listing is written in French and carries the tagline "Faites vos courses rapidement", which translates to "Do your shopping quickly". An "Add to Claude" link appears on the plugin's page.